Three weeks into preparing Claude for company-wide use, a deployment manager at a media group is stuck. The person who administers Slack is hearing about the project for the first time, and nobody is sure who holds the top account role.

Later steps in an enterprise Claude Cowork rollout stall this way when the rollout team is not looped in early. Cowork lets staff delegate multi-step work to Claude, and these people should be identified before starting:

- The Primary Owner. There is one per organization, so confirm who holds it.
- A DNS admin and an identity provider (IdP) admin, already done if the company is on Claude Enterprise.
- Connector owners, one per data source, such as M365, Slack, and Google Workspace.
- A mobile device management (MDM) admin, if deploying centrally.

The team also includes internal champions for the pilot group.